Once a month, an IT administrator at a design agency messages each team lead to ask who belongs to that team's Workspace, then types the answers into a spreadsheet. The replies arrive late and often disagree with one another.

The Claude API can answer the question directly. Its List Workspace Members endpoint returns the members of one Workspace. It uses the `GET` method on this path:

```
GET /v1/organizations/workspaces/{workspace_id}/members
```

The administrator replaces `{workspace_id}` with the ID of the Workspace to be checked and sends the request to `https://api.anthropic.com`. The members come back in the `data` array of the response. Because the path names a single Workspace, an agency with four Workspaces makes a separate call for each one, changing the ID every time.